`feed-reader` is the only worker in Reg Monitor that touches untrusted documents. Reg Monitor, a Claude Managed Agent template in Anthropic's claude-for-legal repository, treats regulatory feed content as untrusted input, including Federal Register entries, agency RSS posts and paid feed alerts, and separates its work into three isolation tiers. Within that design, `feed-reader` is limited to the `Read`, `Grep` and `WebFetch` tools and has no connectors. What it passes back is length-capped, schema-validated JSON.